Two things can leave a staff organization on Claude Platform without safeguards even after the terms are accepted. One is processing protected health information (PHI), which holds whether or not the company has signed a Business Associate Agreement (BAA) with Anthropic. The other is turning on HIPAA readiness, a choice that can't be reversed. Either one means the internal organization doesn't get Enterprise Frontier Safeguards (EFS), Anthropic's beta feature.